Fatima administers Claude Enterprise for a manufacturer and needs one group called "Engineering" today. Writing a whole program for a single request seems excessive, and she already has a terminal open with her API key in an environment variable.

A single curl command to the Claude API's Create RBAC Group endpoint does it (RBAC is role-based access control):

```bash
curl https://api.anthropic.com/v1/organizations/rbac_groups \
    -H 'Content-Type: application/json' \
    -H 'anthropic-version: 2026-10-21' \
    -H "Authorization: Bearer $ANTHROPIC_API_KEY" \
    -d '{
          "name": "Engineering"
        }'
```

The JSON body supplies `name`, the only body parameter. The `Authorization` header passes the key from `ANTHROPIC_API_KEY` as a Bearer token, and it is wrapped in double quotes so that the shell fills in the variable. The endpoint, `POST /v1/organizations/rbac_groups`, is in beta and available to Claude Enterprise organizations only.